**Turning customer-owned storage on or off**

Customer-owned storage for a user profile is either enabled or disabled in the Claude API's beta Google-managed data controls, and the `type` field identifies which variant applies. Setting the `storage` control calls for `BetaGoogleManagedStorageEnabledParams` or `BetaGoogleManagedStorageDisabledParams`, which together form `BetaGoogleManagedStorageControlParams`. The control's state is given as `BetaGoogleManagedStorageEnabled` or `BetaGoogleManagedStorageDisabled`, the two options of the type named `BetaGoogleManagedStorageControl`.